**Q: I ran an `ant` list command and landed in some tree view. What is it, and how do I get out?**

Press `q` to exit. What you're looking at is the interactive explorer in the Claude API's `ant` CLI, a terminal user interface (TUI) built for browsing large responses by folding and searching. The controls are short:

- Arrow keys expand and collapse nodes.
- `/` starts a search.
- `q` leaves the explorer.

It appeared because list and retrieve commands open the explorer by default when they're connected to a terminal. You can also request it explicitly through the `--format` flag with the value `explore`:

```bash
ant models list --format explore
```